**When do I have to fill in `gateway.config.tunnel_domain`, and where does the value come from?**

It is required whenever the Claude Platform MCP tunnel chart (research preview) runs with `setup.enabled` set to false, the manual path without programmatic access. Copy the domain from the tunnel's detail page in the Claude Console and replace the placeholder in `values.yaml`:

```yaml
setup:
  enabled: false

gateway:
  config:
    tunnel_domain: YOUR_TUNNEL_DOMAIN_HERE
```

Use the same domain you exported as `TUNNEL_DOMAIN` when generating the server certificate. With `setup.enabled` true, the domain reaches the proxy a different way: the chart takes it from the Secret and injects it as a `-tunnel-domain` flag.